Dmitri maintains a scheduling app for a chain of gyms and is adding a feature that posts to Zoom chat as the signed-in trainer. His configuration has two empty fields, one for the authorization address and one for the token address, and he isn't sure what belongs in each.

His feature is a user-type Zoom Team Chat integration, meaning it uses the Team Chat API with `authorization_code` auth (User OAuth). The Zoom plugin's Team Chat get-started guide, in Anthropic's knowledge-work-plugins repository, tells developers to use the OAuth endpoints correctly and names one for each job:

- authorize: `https://zoom.us/oauth/authorize`
- token exchange: `https://zoom.us/oauth/token`

Dmitri puts the first URL in the authorization field and the second in the token field. With the OAuth code flow in place, his app can call `POST /v2/chat/users/me/messages` with a bearer token.